The prompt of the advisor tool in the beta Messages API of Claude Platform goes uncached unless the tool definition asks for caching. To let later advisor calls in one conversation read a stable prefix, every call has to write a cache entry with a chosen time to live (TTL). On an `advisor_20260301` definition, the field that enables this is `caching`, an optional `BetaCacheControlEphemeral` value, and not the separately listed `cache_control`.